The review-reputation skill of Anthropic's Small Business plugin names a pairing as its strongest churn signal: a customer who left a negative review and then stopped ordering. Although the skill otherwise sorts quiet customers by past value, it flags these customers at the top regardless of value. Its explanation is that they told the business exactly what was wrong and left anyway, which makes them the most winnable, since the fix is already known.